Two details in the final output tell you that a Claude Enterprise MCP tunnel's new connect token was saved on Docker Compose: the time is the current one, and the size is greater than zero. The output comes from this command, used in the deployment directory when the install's token isn't on the correct tunnel's page:

```bash
(
  sudo -v && printf 'Connect token: ' && read -rs TOKEN; echo
  [ -n "$TOKEN" ] && printf %s "$TOKEN" |
    sudo install -m 0400 -o 65532 -g 65532 /dev/stdin data/connect-token &&
    sudo ls -l data/connect-token
)
```

Added hosts postpone it, and research preview tunnels below release 3.0.0 aren't covered. The file written is `data/connect-token`.